**`error.details.error_code` and `message` after a failed attach**

`error.details.error_code` names the cause when an Admin API request to attach a customer-owned bucket fails under Enterprise Frontier Safeguards (EFS, beta). Values include `approval_required`, `workspace_policy_violation`, and `human_review_on_with_external_storage`. A request that fails with one of the documented attach codes changes nothing, with one exception: the `message` may list changes that were saved. Read the code for the reason and the `message` for anything that was kept.